Create Service Account Workspace Member, the beta Claude API endpoint at `POST /v1/organizations/workspaces/{workspace_id}/service_accounts`, refuses archived resources on both sides of the membership. When the workspace identified by `workspace_id` is archived, the endpoint returns HTTP 400. When the service account identified by `service_account_id` is archived, it cannot be added and the endpoint rejects it.